A private equity associate wants to know how heavily a target company is borrowed against its earnings and whether it can keep up with interest payments. When a user asks for credit analysis, or a template explicitly requires it, the 3-statement-model skill in Anthropic's anthropics/financial-services repository gives Claude three metrics that address this, displayed on the Balance Sheet tab.

Total Debt / EBITDA is the leverage multiple, calculated as Total Debt / LTM EBITDA, where LTM means last twelve months. Net Debt / EBITDA shows leverage net of cash and is calculated as (Total Debt - Cash) / LTM EBITDA. Interest Coverage is EBITDA / Interest Expense, and it measures the ability to service debt. The first two answer the associate's borrowing question, and the third answers the one about interest.